Trellis is a plugin listed in the Claude marketplace on claude.com. Its full name there is "Trellis - Claude for Trial Court Litigators", and its intended users are lawyers who litigate in trial courts. The marketplace page carries the tagline "Claude for Trial Court Litigators", an "Add to Claude" button, a short description and a list of the plugin's tools.